While waiting on review for his branch, Emeka keeps a browser tab open and refreshes it every few minutes between prompts to Claude Code, checking whether a teammate has approved the pull request.

The PR review status indicator puts that answer in the terminal. Claude Code 2.1.20 (January 27, 2026) added it to the prompt footer as a colored dot with a clickable link. It shows the state of the current branch's PR as one of four values:

- approved
- changes requested
- pending
- draft

Two days later, Claude Code 2.1.23 (January 29, 2026) changed merged pull requests to show a purple status indicator in the same footer. Emeka can glance at the dot, click the link when changes are requested, and read purple as merged.